Creating, listing, reading and removing files on Claude Platform on AWS each call for a different IAM action. `POST /v1/files` requires `CreateFile`, `GET /v1/files` requires `ListFiles`, and `DELETE /v1/files/{id}` requires `DeleteFile`. Metadata and content are not split into separate permissions, so anyone with read-only access who can call `GET /v1/files/{id}` can also pull the bytes from `GET /v1/files/{id}/content`. Both of those routes are authorized by `GetFile`.